An open-source data connector has a required "Anthropic key" field and a fixed address of `https://api.anthropic.com`. Its maintainer receives two bug reports, one from a team that uses Claude through AWS and one from a team on Google Cloud, both unable to complete the form for importing their Claude events.

The connector reads the Compliance API Activity Feed, and how it authenticates depends on the platform. A direct call goes to `https://api.anthropic.com/v1/compliance/activities` with a Compliance Access Key or Admin API key in the `x-api-key` header. On Claude Platform on AWS and on Claude Models on Google Cloud (Anthropic managed), requests use that platform's base URL and credentials in place of a key. The maintainer should make the base URL a setting and let those two platforms' users supply platform credentials, leaving the key field for direct access only.